# Worked Example: Capacity Planning for a Move to Claude Sonnet 5

A team sends long contracts to the Claude API and plans to switch to Claude Sonnet 5 (`claude-sonnet-5`), released June 30, 2026. Its largest prompt measured 600,000 tokens before the migration, and monthly prompt volume was 100 million tokens.

**Token estimate.** The new tokenizer in Claude Sonnet 5 yields roughly 30% more tokens for identical text. Applying that factor:

- Largest prompt: 600,000 × 1.3 ≈ 780,000 tokens
- Monthly prompts: 100 million × 1.3 ≈ 130 million tokens

Both results are estimates, since the real increase depends on content and workload shape.

**Fit.** About 780,000 tokens is within the model's 1M token context window. Output is limited to a maximum of 128k tokens.

**Price.** Claude Sonnet 5 costs $2 / $10 USD per MTok (million tokens). The rate began as introductory pricing and was made standard on August 10, 2026. The team applies it to the enlarged token estimate, not the old count.

**Throughput.** Rate limits across the Claude API were raised on June 26, 2026. At every usage tier, Claude Sonnet and Claude Haiku limits now equal those of Claude Opus, and the tiers were merged into three: Start, Build and Scale. The change lowered nobody's limits and required no action. The team reads its tier and actual limits at platform.claude.com/settings/limits in the Claude Console and compares them with the higher token volume.

**Feature check.** Claude Sonnet 5 carries the tools and platform features of Claude Sonnet 4.6, apart from Priority Tier. Any workload that depends on Priority Tier cannot get it on Claude Sonnet 5, so the team identifies such traffic before switching.